How much clicking does it take to catch rendering bugs in an eval report? For the claude-api skill's full viewer, the sample is small: a case that passed and a case that failed from the Eval table, plus two or more conversations from the Transcripts tab. Summary table rows are the exception to sampling, since with multiple variants each non-baseline row is checked. The file being verified this way is `report.html`.